Plain retrieval of a page or PDF with no extras corresponds to the oldest Claude Platform web fetch version, `web_fetch_20250910`. Filtering fetched content with code that Claude writes, known as dynamic filtering, starts at `web_fetch_20260209` and works with Claude 4.6 and later models and Claude Mythos Preview. For filtering together with cache bypass there is `web_fetch_20260309`. Agentic workflows that need control over response inclusion use the newest version, `web_fetch_20260318`, which filters dynamically as well.